**Naming a person to contact when requesting records from Anthropic**

An agency that emails Anthropic for records should name the individual in charge of the matter, in addition to naming the agency itself. That individual might be a detective or an investigator. The message should also carry this person's phone number and the agency's official request email address. These items form the contact information in a law enforcement request, which only agents authorized to gather evidence for an official investigation are invited to submit.